**Q: People keep mentioning the "primary thread" in Claude Managed Agents. What is it, and where do the other threads come from?**

The primary thread is the session-level event stream. It's where the agent that the session runs reports its activity. A session thread in general is a context-isolated event stream with its own conversation history, and each agent in a multiagent session has one.

The other threads are spawned at runtime, when the session's agent delegates work to subagents. A workflow run, which is the background execution of a program the agent wrote to run many agents, creates threads as well. Managed Agents is in beta under the header `managed-agents-2026-04-01`.